A founder of a small logistics software company has no sales team and needs a list of businesses to approach, but she has no interest in learning a query syntax to get it. Sprouts Data Intelligence, a listing in the Claude marketplace on claude.com, addresses this need. It gives access to Sprouts.ai's B2B prospect database, a collection of business contacts and companies, through natural language queries, so a request is phrased in ordinary words. Its tagline reads "From query to qualified lead in seconds." That speed is the listing's own claim. To start, she goes to the page at https://claude.com/marketplace/plugins/sprouts and selects the "Add to Claude" link, which opens in a new tab.